The Box connector, which connects Claude to enterprise content in Box, includes three tools for Box hubs: `list_hubs`, `get_hub_details` and `get_hub_items`. Its tool list in the Claude marketplace also contains `list_tasks` and `who_am_i`. As with the connector's other tools, administrators manage which are available, and existing Box permissions and governance controls apply.